**Delete a Memory Store on Claude Platform on AWS (beta)**

On Claude Platform on AWS, the beta Delete a Memory Store endpoint is reached at the regional host `aws-external-anthropic.$AWS_REGION.api.aws`. The curl request is signed with AWS SigV4 and includes a session token and a workspace ID. It deletes the store with all its memories and memory versions, and it can't be undone.

```bash
curl https://aws-external-anthropic.$AWS_REGION.api.aws/v1/memory_stores/$MEMORY_STORE_ID \
    -X DELETE \
    -H 'anthropic-version: 2026-10-21' \
    -H 'anthropic-beta: agent-memory-2026-07-22' \
    --aws-sigv4 "aws:amz:$AWS_REGION:aws-external-anthropic" \
    --user "$AWS_ACCESS_KEY_ID:$AWS_SECRET_ACCESS_KEY" \
    -H "x-amz-security-token: $AWS_SESSION_TOKEN" \
    -H "anthropic-workspace-id: $ANTHROPIC_AWS_WORKSPACE_ID"
```